**Q: I'm treating every `claude_artifact_partner_send_requested` event as proof that a copy of an artifact now exists in a third-party app. Is that safe?**

That reading goes too far. This Compliance API activity (`ClaudeArtifactPartnerSendRequested`, returned by `GET /v1/compliance/activities`) records the request: a member used "Send to" on an artifact to ask Claude to make a copy in a partner application. It is logged whether or not Claude made the copy, so its presence doesn't establish that a copy exists.

The reverse inference fails as well. The member's Claude app is what reports these requests, and some may not be recorded. An artifact with no such activity in the feed may still have been the subject of a "Send to" request.